**Q: I came across something called "reorder-policy" in one of Anthropic's GitHub repos. What is it?**

It is a skill file from the StockPilot workshop materials, stored at `agent-decomposition/.claude/skills/reorder-policy/SKILL.md` in the `anthropics/cwc-workshops` repository. The materials were written for Workshop W5 at Code with Claude 2026. StockPilot is the workshop's example inventory-management agent for an outdoor-gear retailer, and this skill encodes its reorder rules: how to decide whether a SKU (a stocked product) should be reordered, and how many units to order. The repository marks these as workshop materials that are not maintained and not accepting contributions.